**Why Claude Code's Console setting doesn't cover all of Claude Desktop**

A fintech administrator wants every use of the Claude app to go through the company's Claude Console organization. He told Claude Code to accept only Console logins, then watched a colleague start a coding session and a chat in the desktop app with her claude.ai account.

Claude Code's managed settings reach only part of this. With `forceLoginMethod` set to `"console"` there, people can still run local Code tab sessions in Claude Desktop on a claude.ai account. Setting `forceLoginOrgUUID` in those same settings to Console organization IDs only does stop such sessions from starting, but Chat remains usable with the claude.ai account.

Closing both paths means moving the whole app to a third-party (3P) deployment with Claude Console sign-in. On Claude Desktop v4.16336.0 or later, the Claude Desktop policy does this through `inferenceProvider` and `deploymentMode`.